**`error.details.error_code` on EFS attach failures**

`error.details.error_code` is the field to check when an Admin API request that attaches a customer-owned bucket to a workspace fails under Enterprise Frontier Safeguards (EFS, in beta). Documented attach codes include `human_review_on_with_external_storage`, `approval_required`, `workspace_policy_violation`, and `storage_not_attachable`. A request that fails with one of the documented codes changes nothing, unless its `message` lists changes that were saved.